# Code review: a Python compaction test that stops too early

The change under review is meant to prove that thinking in kept turns survives Claude API compaction (beta). Kept turns are those left out of the compaction request and sent after the summary block. `MODEL`, `SYSTEM`, `BETAS`, `THINKING` and a four-message `history` come from the test's setup.

```python
summary = client.beta.messages.create(
    model=MODEL,
    max_tokens=16000,
    system=SYSTEM,
    betas=BETAS,
    thinking=THINKING,
    messages=history[:2],
    compaction={"type": "summarize"},
)
assert summary.stop_reason == "compaction"
```

**Comment 1.** The call reuses the conversation's settings and checks the stop reason, which is right. The assertion only proves that a summary exists, though. A follow-up request is needed:

```python
history = [
    {"role": "assistant", "content": summary.content},
    *history[2:],
    {"role": "user", "content": "Which day should the release go out?"},
]
after = client.beta.messages.create(
    model=MODEL,
    max_tokens=8192,
    system=SYSTEM,
    betas=BETAS,
    thinking=THINKING,
    messages=history,
)
assert len(after.input_transformations or []) == 0
```

**Comment 2.** Confirm that `THINKING` turns thinking on and sets `block_binding.prefix_mismatch_behavior` to `"error"`, and that `history[2:]` really contains a thinking block.

**Comment 3.** `MODEL` must run the prefix check, the comparison of returned thinking with its original conversation, and it must be used throughout. A model that cannot read a thinking block drops it and raises no error. `claude-fable-5-1` qualifies: Claude Fable 5.1 is the first model with this check.

**Comment 4.** When this test is ported, the casing changes. The Java and PHP SDKs use `inputTransformations`, `blockBinding` and `prefixMismatchBehavior`, while the Go and C# SDKs use `InputTransformations`, `BlockBinding` and `PrefixMismatchBehavior`.